To look up one RBAC (role-based access control) Role from a Terraform configuration, a user of the Anthropic Terraform provider needs only the role's ID. That ID is supplied as a String in the argument `rbac_role_id`, and no other argument is required. Everything else in the schema is read-only. The data source that performs this single-role lookup is named `anthropic_beta_rbac_role`, and it belongs to the provider published at the address `anthropics/anthropic`, which is in public beta.

```
- `rbac_role_id` (String) ID of the RBAC Role.
```